**Async tools call for a client review**

Async tools let a Claude Managed Agents (beta) agent keep working and responding while its tool calls run, and that changes what a client can assume. Review any client written for sessions without the setting before it handles a session that has it. Check how it treats idle events, whether it waits for webhooks, what event order it expects, who it thinks wrote a tool result, how it behaves at `requires_action`, how it detects failed turns, and what it does on reconnecting.